# Choosing a patent sub-mode in `/claim-chart`

Patent mode of the `/claim-chart` skill, part of the litigation-legal plugin in Anthropic's claude-for-legal repository, has three sub-modes. The choice depends on what the claims are to be compared with.

- **Are you mapping claim elements against an accused product?** Use `--infringement`. The skill lists Patent Local Rule (PLR) 3-1 infringement contentions, IPR/PGR response exhibits and complaint exhibits as its uses.
- **Are you mapping them against prior art?** Use `--invalidity`, which serves PLR 3-3 invalidity contentions, IPR/PGR petition exhibits and §102/§103 defenses.
- **Are you auditing a chart that someone else produced?** Use `--review`, and have that chart ready for Claude to load.

Whichever you choose, the skill has Claude collect these answers.

**Side.** Asserting or defending flips the infringement/invalidity framing in patent mode. In the skill's civil mode, the same answer flips the burden.

**Forum.** Patent Local Rules differ among N.D. Cal., E.D. Tex., D. Del., the ITC and the PTAB, so Claude is told to flag which controls. Civil charts face a similar variation in pattern instructions, including CACI in California, NYPJI in New York, the federal circuits' pattern charges and state-specific variations.

**Phase.** Pre-filing, pleadings, discovery, MSJ, trial prep or post-trial changes the framing of the output but not the chart.

**Patent number and asserted claims.** Identify which are independent and which are dependent. Unasserted claims stay off the chart unless you ask for them.

**Priority date.** This date establishes the §102 bar and the effective filing date for the AIA or pre-AIA regime.

**Existing constructions.** Supply any Markman order, stipulated constructions or constructions proposed in briefing.